A policy on Claude Platform on AWS can let a principal archive Claude Managed Agents sessions without letting it delete them. `POST /v1/sessions/{id}/archive` is authorized by `ArchiveSession`, while `DELETE /v1/sessions/{id}` is authorized by `DeleteSession`. Reading and changing a session at `/v1/sessions/{id}` use `GetSession` for `GET` and `UpdateSession` for `POST`. On `/v1/sessions`, `POST` needs `CreateSession` and `GET` needs `ListSessions`. The IAM prefix is `aws-external-anthropic`, and the CloudTrail event type for session actions is Data.